**Project scope (Claude Code MCP servers)**

Project scope is the Claude Code installation scope meant for team collaboration. A project-scoped Model Context Protocol (MCP) server loads only in the current project, and its configuration is stored in a `.mcp.json` file in the project's root directory. Check that file into version control, and everyone on the team gets the same MCP tools and services.